Lena, a solo developer, has just finished a feature in Claude Code. She needs a mockup of the settings screen and a short write-up for her client, and her habit is to start both from scratch in separate apps.

She can make designs and docs from Claude Code itself. For the mockup, she uses the command for Claude Design:

```
/design
```

For the write-up, she simply asks Claude for a doc. Where the doc appears depends on how she runs Claude Code. On desktop, the doc opens in the side panel. In the terminal, Claude gives her a link to open it on the web.

Designs and docs are kinds of artifacts, the standalone pieces of work that Claude makes for sharing and editing. Artifacts are available in Claude Code on every plan that includes Claude Code.